**Q: Which Kubernetes object renews the TLS cert in a Helm install of the Claude Enterprise MCP tunnel stack, and how do I see the current end date?**

A CronJob named `mcp-tunnel-cert-renew` runs the server certificate renewal for installs on the setup token or "Your own CA" option. Set an alert on its failed Jobs. To print the expiry date, pull the certificate from the secret and pass it to OpenSSL:

```bash
kubectl -n mcp-tunnel get secret mcp-tunnel -o jsonpath='{.data.tls\.crt}' | base64 -d |
  openssl x509 -noout -enddate
```

The command assumes the name `mcp-tunnel`, so substitute your install name if you chose another. With working renewal, the date stays about 30 days away or more.